In a federation rule's `match` block, `claims` maps top-level JWT claim names to the exact string values they must hold. This Workload Identity Federation matcher on Claude Platform handles strings only. Nested, numeric and boolean claims, along with complex ones such as lists and maps, require `condition` with a Common Expression Language (CEL) expression instead. The example requires a top-level `ref` claim equal to `refs/heads/main`.

```json
"match": {
  "claims": { "ref": "refs/heads/main" }
}
```